Rule R3, "Teach-up via named prerequisite", in the math reference of Anthropic's `k12-lesson-differentiation` skill says that below-level scaffolds route students up to grade-level work and are grounded in a named prerequisite, not "just easier." Its approved pattern reads: "Below-level uses [visual model] to surface the [concept] from [prior standard]; students apply that representation to the grade-level problem." Its rejected pattern reads: "Below-level uses simpler numbers / shorter text / fewer steps."